**If I switch on the Mobile app restriction for our Claude Team plan, do people get a warning? I'm picturing everyone suddenly logged out and messaging me.**

They get no advance notice, so tell them before you turn it on. They aren't logged out, though. On Team and Enterprise plans, blocked users stay signed in and can still use their personal account or other organizations.

Someone who opens your organization in a blocked Claude Mobile app sees "Not available in this app" in place of the chat. In a mobile browser, the message is "Not available in a mobile browser." From there they can log out, or switch to another organization if they have one. Claude Duet may show different wording.